**I want Claude to reason first and then call my tool, and I also need predictable arguments. Should I just force the tool?**

Forcing it removes the reasoning you want. In the Claude API, a `tool_choice` of `any` or `tool` with adaptive thinking produces a response that starts with the call and has no thinking block, on models that accept forced tool use at all.

Handle your two needs separately. For reasoning ahead of the call, set `tool_choice` to `auto` and explain in the prompt when Claude should use the tool. For a guaranteed shape of the tool input or of the answer, use strict tool use or structured outputs.